**A newsroom tool that prints the same paragraph twice**

Editors using a Go drafting tool notice that, after their connection to a Claude Managed Agents session recovers, some of the agent's paragraphs show up a second time. The tool already opened `stream` with `StreamEvents` and filled `seenEventIDs` with the IDs of past events, but its live loop never consults that set.

The live loop needs a lookup before any handling:

```go
for stream.Next() {
    event := stream.Current()
    if _, seen := seenEventIDs[event.ID]; seen {
        continue
    }
    seenEventIDs[event.ID] = struct{}{}
    switch event := event.AsAny().(type) {
    case anthropic.BetaManagedAgentsAgentMessageEvent:
        for _, block := range event.Content {
            fmt.Print(block.Text)
        }
    }
}
if err := stream.Err(); err != nil {
    panic(err)
}
```

Known IDs are skipped with `continue`. A new ID joins the set, and a type switch on `event.AsAny()` handles the event. `stream.Err()` is checked after the loop. The full loop also needs a case for the session's idle event so that it ends with the turn.